**Can Claude Code sessions talk to each other on Windows?**

They can from version 2.1.239, which made cross-session messaging available on Windows as it already was on macOS and Linux. Claude Code sessions across your machines find each other with `ListAgents` and message each other with `SendMessage`.

That release also widened what the listing reports. `ListAgents` now tells a session its own name, which is the name peers use to message it, and a `SendMessage` addressed to that own name says so instead of answering "no agent named …". Both `ListAgents` and `/list-agents` now list live teammates too. Previously only subagents and other sessions appeared, so a reachable teammate looked absent.